# How to start a Claude Cowork session

**Before you begin.** You need a paid Claude plan (Pro, Max, Ultra, Team, or Enterprise) and an internet connection that stays active for the whole session. Web and mobile access is in beta on Team, and on Enterprise an owner has to enable it.

**Steps**

1. Open Claude at claude.ai, in the Claude Desktop app, or in the Claude mobile app.
2. Select "Cowork" in the message box.
3. Describe the task.
4. Review Claude's approach, then let it run.

If the message box has no "Chat" and "Cowork" options, you have the new Claude experience, which combines the two. Skip step 2, because any conversation can take on a Cowork task.

**Check the permission setting.** In the new experience, the message box offers Auto, where Claude keeps working and an automated check reviews most actions, and Manual, where Claude pauses for your approval. Auto is rolling out as the default on Pro, Max, Ultra, and Team. Manual is the Enterprise default, except in the Cowork side panel in Chrome. If Manual was your last choice in a browser or app, new conversations there keep starting in Manual. If you never chose a mode, they start in the default.

**While it runs.** Progress indicators show each step, and Claude surfaces its reasoning and approach. Complex tasks may use several sub-agents at once. You can course-correct mid-task, open the session on another surface to monitor it, answer questions, or redirect it, or you can leave and return when Claude finishes. Before Claude permanently deletes any file, a permission prompt appears, and the deletion proceeds only if you select "Allow."